**Stating the sample behind a latency result**

Task count and run count accompany every before-and-after report of a Claude API latency change. They tell the reader how much evidence stands behind the two figures. Where only one run was made, the report says plainly that the result is indicative, because a lone run gives no view of how much timings vary between repeats.